A game studio is porting its engine to a new build system with a coding agent on Claude Opus 4.7. Runs last well over an hour and consume millions of tokens. The lead developer has been flipping the effort setting between `high` and `max` and wishes for a step in the middle.

That step exists. The `xhigh` effort level was added on Claude Opus 4.7 on April 16, 2026, and these three levels rank as follows:

```
high < xhigh < max
```

Anthropic tuned `xhigh` for long-running agentic and coding tasks, meaning those over 30 minutes, with token budgets in the millions. The engine port matches that description on both duration and size. The studio selects `xhigh` as the effort level on Claude Opus 4.7, and no beta header is required.